A workload that caches its identity provider JWT and submits it again may find the second token exchange rejected by Workload Identity Federation on Claude Platform. This happens when the JWT includes a `jti` claim, because Anthropic treats a repeated `jti` for the same issuer as a replay and allows just one exchange. Tokens that contain no `jti` fall outside this protection. The behavior is on by default and is controlled by a field on the issuer named `check_jti`.